Tying a rent roll out against leases is one task in reviewing a commercial real estate deal, alongside abstracting leases and loan agreements and checking T12 operating statements. In the Claude marketplace, these tasks are listed for a component that works with the cre_* tools. That component is named deal-review, and it belongs to the CREparser Deal Review plugin.